By default, a custom subagent in Claude Code has access to all the tools that subagents can have. To narrow that down to a chosen set, such as reading files, searching them and running shell commands, name those tools in the `tools` field of the subagent's frontmatter. Both a comma-separated string like `Read, Grep, Bash` and a YAML list are accepted. A subagent that won't start and reports an error listing your entries usually has a `tools` value in which not one entry matches an actual tool.